If a chart image or a PDF report already sits at a web address, a Claude API developer can point to that address and skip the base64-encoding step. The Messages API gained this option on February 27, 2025, and it covered both images and PDF documents. The blocks that carry the reference are called URL source blocks.